A travel-planning chat in Ruby runs Claude Fable 5.2 on a provider without server-side refusal fallbacks. The developer has created the client with `Anthropic::BetaRefusalFallbackMiddleware`, which makes the Anthropic Ruby SDK retry a refused request on another model. Many travelers chat at once, each over many turns, and he wonders what has to be tracked for each of them.

The middleware is used with a state object, `Anthropic::BetaFallbackState`. Create one per conversation, and pass it as `request_options: {fallback_state: state}` on each `client.beta.messages` call in that conversation. Leave `fallbacks` out of these requests.

```ruby
state = Anthropic::BetaFallbackState.new  # once per conversation

response = client.beta.messages.create(
  model: provider_model_id,
  max_tokens: 16000,
  messages: conversation,
  request_options: {fallback_state: state}
)
```

Later turns from the same traveler reuse that `state`, and a new conversation gets its own. `provider_model_id` is the provider's ID for the model.